An operations lead at a landscaping company, Dmitri, has been asked which of the crew's everyday tools could work together with Claude. So far he has been collecting tips from colleagues and forum posts in a spreadsheet, and he would prefer one place to look through the options himself.

That place is the Claude Connectors directory, found at https://claude.ai/customize/connectors in claude.ai. Connectors link Claude to outside services, with Google Calendar being one example. The directory is open for browsing, and it lists two kinds of entries: verified integrations and community integrations.

Dmitri can go through the directory and compare it with his list of tools. Because verified and community integrations both appear there, he should not assume that every entry he finds is a verified one. When he finds a connector for a service that he wants, he connects it from the directory.